**When access ends after a self-serve Enterprise cancellation**

An organization that cancels its self-serve Claude Enterprise plan partway through the year does not lose Claude on that day. Access lasts for the rest of the annual billing cycle already under way, and the plan ends when that cycle closes. The roles able to start the cancellation are Owner and Primary Owner, and they do it under Organization settings > Billing.